When writing an MCP (Model Context Protocol) client in Rust with `rmcp` 3.4, as the 2026-07-28 tutorial does, each type has to be imported from the right module. `TokioChildProcess` is found in `rmcp::transport`. `RunningService`, `RoleClient`, `ClientServiceExt` and `ClientLifecycleMode` belong to `rmcp::service`. `Tool`, `CallToolRequestParams`, `CallToolResult`, `ClientConfig`, `ClientCapabilities`, `Implementation` and `ProtocolVersion` all come from `rmcp::model`. The field that stores the active MCP session combines names from the `service` and `model` modules:

```rust
session: Option<RunningService<RoleClient, ClientConfig>>,
```